Granting the connected Google Cloud identity access to a Cloud Storage object is the fix when Claude can't fetch that object from a link carrying its own signature. In Claude Tag's federated agent access, Agent Proxy attaches the connection's token to such a request on any host in the Google Cloud connection's **Allowed hosts**, so Google evaluates what the identity may access and not the signature. This current behavior, which may change, is the limit on signed URLs.